IDC Quanta, a connector in the Claude marketplace, is described in its own listing as "the technology intelligence fabric for AI-enabled enterprises". The listing also characterizes the material behind the connector: IDC's research library, which it says is built from 60+ years of market intelligence and more than 15 billion data points. Both the quoted phrase and the two numbers are the listing's claims about IDC Quanta and the library it connects to Claude.